Getting a Managed Agents session running in the claude-quickstarts poller demos takes two terminals. In the second, `ant beta:sessions create ... --initial-event ...` creates the session with IDs taken from `claude-lock.json`, and the `docker-memory/` variant also passes `--resource "{type: memory_store, ...}"`. In the first, a script builds the image and begins polling, and the sign of health is a final output line of `polling env=env_...`. For `openshell/`, a missing gateway response makes it quit before building anything. That script is `./start.sh`.